**Q: Our MCP server has several clients connected. Can we broadcast the elicitation completion to all of them and let each figure out whether it cares?**

Broadcasting is not allowed under MCP proposal SEP-1036 (created 2025-07-22). The `notifications/elicitation/complete` notification, which signals that an out-of-band URL mode elicitation has finished, MUST go only to the client that initiated the elicitation request. It also MUST include the `elicitationId` established in the original `elicitation/create` request.

Clients have a matching duty: they MUST ignore any such notification whose ID is unknown to them or refers to an elicitation that is already completed. These rules come from the design as accepted in SEP-1036, which is Final and preserved as a historical record. The current MCP specification and its changelog are authoritative.